**Q: Can Claude Opus 5 read a chart or rebuild a web page from a screenshot? I'm inheriting a project whose prompt has three paragraphs of hand-holding for images.**

Both tasks are among its strengths. Claude Opus 5 is strong at understanding charts, documents and diagrams, and it is also strong at UI and frontend visual replication, which covers reproducing an interface from an image of it.

As for those three paragraphs: if they were tuned for a prior model, they are prompt-side vision workarounds, and Claude Opus 5 might no longer need them. That isn't guaranteed for every workaround, so re-validate them instead of keeping or deleting them on faith. Run your image cases with and without the extra instructions and compare the output.